**The shape of a hook event entry**

Each Claude Code hook event in the plugin-dev hook-development skill's examples holds an array of entries. An entry has a `matcher`, with values such as "Write", "Write|Edit", "Edit" or "*", and a `hooks` array whose objects have `"type": "command"` or `"type": "prompt"`. One example reads:

```json
"PreToolUse": [
  {
    "matcher": "Write",
    "hooks": [
      {
        "type": "command",
        "command": "${CLAUDE_PLUGIN_ROOT}/hooks/validate.sh"
      }
    ]
  }
]
```